**Q: Anything to verify before the first request hits an Enterprise Frontier Safeguards workspace so that we don't end up missing Transcripts?**

Confirm that the Compliance API is on, and keep it on afterward. With Enterprise Frontier Safeguards (EFS, in beta) on Claude Models on Google Cloud (Anthropic managed), requests sent while the Compliance API is off might not have a Transcript. Turning it on later may not fill the gap for those requests.

The **Compliance API** toggle is on the Claude Console's Compliance page at platform.claude.com/data-controls/compliance. Open that page in another tab while you configure the workspace, so that you stay on the Data retention page for the remaining steps before saving.